Work down a fixed order when a Claude API cost estimate needs per-token prices. Start with the live Pricing page from Anthropic. If that fetch fails, compute realized rates from the cost and usage reports of the Usage and Cost Analytics API. Without those reports, ask whoever owns the account for the current rates. Memory sits at the bottom, whichever Claude model is being priced. Should every other route be closed and a number still be wanted, the recalled rate may be written, tagged "unverified - from memory" each time it shows up.